**Q: I'm pretty new to this. I added Anthropic's PHP package to an empty project. Is that everything, or does it depend on something else to make web requests?**

One more piece is needed. The Anthropic SDK for PHP needs a PSR-18 HTTP client, meaning an HTTP library that follows the PSR-18 standard for PHP. If your project has no such client yet, add Guzzle with Composer:

```sh
composer require guzzlehttp/guzzle
```

Guzzle is the suggested choice for a project that lacks a client. The actual requirement is PSR-18, so a project that already has a PSR-18 client installed doesn't need to add Guzzle. For a fresh project on PHP 8.1.0 or later, the setup is two commands: `composer require "anthropic-ai/sdk:^1.25.0"` for the SDK and the Guzzle command above.